**How to install the Claude for Financial Advisors plugin**

Claude for Financial Advisors is Anthropic's suite of connectors, which let Claude access systems such as custodians and portfolio platforms, and skills, which use that information for tasks like meeting prep. Its plugin bundles both into a single install.

1. **Check the plan.** Anthropic recommends Enterprise plans for registered investment advisers, because Enterprise includes the audit logs that support recordkeeping. The steps below apply to a firm that already has an Enterprise license.
2. **Find the plugin.** Open Cowork and look for "Claude for Financial Advisors" in the plugin browser. The marketplace is an alternative place to install it from.
3. **Install it and follow the guided setup.** The setup connects the firm's tools. The plugin works with BlackRock, Charles Schwab, Addepar, Envestnet, iCapital, Orion, Wealthbox, Wealth.com and Zocks, and advisors choose which of these to connect.

Two of those partners described their integrations in Anthropic's announcement of the product. According to Orion, its plugin for Claude for Financial Advisors brings a firm's portfolio and CRM (client record system) data into meeting prep, follow-up drafts and pipeline review, "all within the firm's existing permissions and controls." Addepar said that its collaboration with Anthropic brings Addepar's portfolio intelligence into Claude, and that the world's leading investment professionals rely on its data and intelligence foundation to manage nearly $10 trillion in assets.

After setup, administrative actions such as CRM updates and draft client communications are staged by Claude for the advisor's review and approval.